Elixir LS is a plugin for Claude Code, listed in the Claude marketplace under the identifier `elixir-ls-lsp`. It integrates ElixirLS, a language server for the Elixir programming language, with Claude Code. Through that integration, the plugin provides code intelligence and diagnostics for Elixir projects. Its marketplace tagline reads "ElixirLS for Claude Code — code intelligence and diagnostics for .ex, .exs, .heex files."